# Notebook or script: which form of the repository reviewer to run

The Claude Cookbook's scheduled repository reviewer, built on the Claude Agent SDK in Python, comes as a notebook and as a companion script, `scheduled_review.py`. They share schemas and reply readers and suit different jobs.

**To check that the reviewer is correct, use the notebook.** Its demo repository provides an answer key. The cold first review should flag the environment leak in `app/config.py` and the missing zero guard in `app/math_utils.py`. After the guard is fixed and an unbounded retry is added in `app/retry.py`, the resumed follow-up should keep the leak under its earlier id, move the guard's id to `resolved`, and report the retry as new.

**To see what a failure looks like, use the notebook too.** It wraps each run in `except ResultError as exc:`, since the Agent SDK raises `ResultError` when a run ends with a terminal error result. The handler logs `exc.subtype`, `exc.terminal_reason` and the cost:

```python
cost = (exc.data or {}).get("total_cost_usd")
cost_str = f"{cost:.4f}" if isinstance(cost, (int, float)) else "n/a"
```

**To run follow-up after follow-up, use the script.** The notebook always compares against run 1. A second follow-up there shows `prior_review_id_echoed=False` and prints the continuity warning `RESUME-LINK-BROKEN`, even though the session resumed properly. The script records a new baseline at the end of every run, so the link holds across repeated follow-ups.

**To run unattended, use the script.** Each scheduled cycle is a single invocation, launched from the script's own service directory with the repository to review passed as the argument. Its narrow `except ResultError` path exits non-zero. Read the script through once before putting it on a schedule.